An esports team's match-review bot ingests long play-by-play notes. Its developer plans to begin summarizing only when the chat is almost full, and budgets traffic at one call per player.

Both assumptions break under background compaction on the Claude API, the beta (`compact-2026-09-04`, select models) in which Claude writes a summary while the conversation continues. The first cost is traffic: a compaction request counts against rate limits like any other request, and during its run the application has two requests open at once. The second cost is space: until the swap happens, each turn is still sent on the full history, which keeps growing.

The bot should therefore start the compaction request early, while the context window can still hold the turns that arrive before the summary does, and allow for the extra concurrent request in its capacity plan.